A model ID in the Claude API is the string that tells the API which model a request is about, such as `claude-opus-4-8` for Claude Opus 4.8. The API needs this string to be exact. An ID that a developer guesses or assembles from a naming pattern may be incorrect, and an incorrect ID causes an API error. Where a model has an alias, the alias is the form to use. Developers who want the latest information on models can query the Models API directly or consult the Models Overview page.